Laura Liibbe, senior director of product at the National Domestic Workers Alliance (NDWA), acknowledged a cost to deleting conversation data from the Ask Aya support tool after seven days. For a nonprofit, she said, losing that data can be significant for any kind of impact analysis. NDWA responds by anonymizing and aggregating conversations and by monitoring weekly to pull out themes and key impact indicators. Her verdict was that "it's worth it to protect workers' data."